**Q: How long should a CLAUDE.md for Claude Code be, and how should it be written?**

A: Anthropic recommends keeping it under 200 lines, giving it an owner, and reviewing changes to it like code. CLAUDE.md is the markdown file of project instructions that Claude Code loads into context, and Anthropic suggests thinking of it as an overview of your codebase, or as an index pointing to other files where Claude can find more information as needed.

For the writing itself, Anthropic says to follow the same rules as for any prompt: be explicit, explain the why behind constraints, and show examples. This advice comes from its June 18, 2026 article on steering Claude Code.